**What changes in the plant profile when a layout is stored**

Storing a floor layout leaves every line of the plant profile untouched except one block, headed `### Floor layout - <site>`, in the file at `profile_path`. Within it, `Layout version` goes up, and each row's `mapping_status` reads `confirmed` where the user approved it and `proposed` or `unmapped` otherwise. The user is not asked to approve again, since the yes from setup already applies. This write is the save turn of the floor view in Claude for Manufacturing's `daily-production-report` skill.